A meal-planning service exposes its Claude assistant only through a deployed web endpoint, and every conversation gets saved to the user's history. The developer wants to measure a new prompt against realistic behavior but worries about a hundred fake dinner plans mixing with customers' records.

One of the invocation options in the claude-api skill's eval workflow fits this case: the eval runner hits the real production API or endpoint while passing test or mock user IDs. Each case then travels the real code path, including the app's retries, tool wiring and context assembly. Since the traffic is attributed to a test account, it stays isolated from customer activity and is easy to clean up afterwards. The general condition still applies: this route is the right pick when it is the option closest to production that can safely run N times in a row.